**Q: Locked file in the export folder. Does data-consolidate stop?**

It doesn't. The data-consolidate skill, which builds the joined plant dataset in the Claude for Manufacturing plugin, tells Claude to carry on past partial input problems. When a file is open and locked, Claude is to handle it gracefully, name that file and continue processing the remaining ones.

A similar rule covers the ERP side. If a field that the customer added to NetSuite is missing, the skill's instruction is "never hard-fail; report it." In both cases the run continues, and the person is told what was locked or missing.